Picture a Claude Managed Agents agent whose system prompt suits almost every run, with a single session calling for different instructions. The prompt (`system`) is set on the agent object, as are `model` and `tools`. Any of these can be overridden at the session level, with effect limited to the session in question. The override is expressed in the session's `agent` field, in the form named `agent_with_overrides`.